**Worked example: merging `message_delta` fields into an accumulated message**

In the Claude SDKs, an accumulator builds a complete message out of the events of a Claude API stream. The CLAUDE.md contributor file of anthropics/anthropic-sdk-typescript states that the accumulated stream returns the non-streaming `Message`, and it lists this helper shape among the things that must match the other Claude SDKs, next to header semantics, model-visible strings and, where the TypeScript SDK has them, client-side policies like the non-streaming `max_tokens`/timeout guard.

Suppose the accumulator already holds a list field with two entries and a usage counter of 10. A `message_delta` event then arrives. The rule is that a field is applied only when it is present.

| What the `message_delta` contains | Result |
|---|---|
| The list's key is omitted | The two entries are kept |
| The list's key holds one new entry | The list becomes that one entry |
| The list's key holds an empty list | The list becomes empty |
| The counter is 25 | The counter becomes 25 |
| The counter is `null` | The counter stays 10 |

An empty list is a present value, so it replaces what was there. A `null` usage counter is treated as though the key had been omitted.

The accumulators copy these fields by hand, and a field missing from that hand-written list is dropped without any warning. CLAUDE.md therefore requires a tripwire test for the list, a check that stops compiling when the generated type changes without the hand-written list. When codegen adds a field, the contributor handles it for stable and for beta, and then updates the tripwire.